# Worked Example: Auditing a Pairwise Judge

Suppose a team's eval shows an LLM judge (a model that grades outputs) two answers. The human-written answer always appears first under the heading "reference," and the prompt asks only "Which response is better?" The audit checklist in Anthropic's eval-audit-and-sweep skill, from the "Picking the Right Model" workshop in the cwc-workshops repository, would raise three points about this hypothetical setup.

The fixed order invites position bias, since the checklist holds that judges systematically favour one position whatever the content. Randomising A/B order for each example addresses it, as does scoring every pair twice with positions swapped and averaging. The heading invites label deference, the tendency to side with whatever is framed as authoritative regardless of quality, so words like "reference," "baseline," or "human" should be kept from the judge. The open-ended question leaves the criteria to the judge's priors and lets scores drift across judge versions. A rubric of checkable items, such as "Does it cite the requested source?", is steadier and easier to calibrate.

`audit.md` also shapes how Claude reports these points. The team may have had a deadline, a constraint or a deliberate tradeoff that Claude cannot see, so each item is written as a suggestion that gives the observation, why it might matter and one concrete change, with the decision left to the user. Claude would name the exact file or function that builds the judge prompt and keep the list to the few findings that matter most. If the rest of the grader is sound, the report says so without manufacturing concerns. Where a remedy is a small code change, of the same kind as pinning a seed, adding a status field, normalising a string before comparison or logging the usage block, Claude offers to make it.